**Q: My Claude Code mod reads a file, changes it and writes it back. How do I avoid overwriting a change that something else made in between? Same question for stored keys.**

Use compare-and-set, which means acting only if the item is still at the version you read. Claude Code 2.1.333 added it for mods in two places.

For files, `$.fs.stat` returns a `version`, and both `$.fs.write` and `$.fs.remove` accept `ifVersion`. The mod takes the version from `$.fs.stat` and passes it as `ifVersion` when it writes or removes the file.

For `$.store`, the mod reads a key together with its version, then calls `set` or `delete` with `ifVersion`. The call acts only while the key stands at that version.